An old helpdesk ticketing tool is pinned to `claude-opus-4-5-20251101`, and its maintainer plans a move to `claude-sonnet-5-6`. The tool relies on Claude asking for a ticket's history and the related knowledge-base articles in one reply. Will both model versions allow that?

Both do. The feature is parallel tool use, in which Claude may return several `tool_use` blocks (requests to run a tool) in a single response. The supported models are:

- Fable: `claude-fable-5-2`, `claude-fable-5-1`, `claude-fable-5`
- Mythos: `claude-mythos-5-2`, `claude-mythos-5-1`, `claude-mythos-5`, `claude-mythos-preview`
- Opus: `claude-opus-5-6`, `claude-opus-5-5`, `claude-opus-5`, `claude-opus-4-8`, `claude-opus-4-7`, `claude-opus-4-6`, `claude-opus-4-5-20251101`
- Sonnet: `claude-sonnet-5-6`, `claude-sonnet-5-5`, `claude-sonnet-5`, `claude-sonnet-4-6`
- Haiku: `claude-haiku-5-5`, `claude-haiku-4-5-20251001`

The maintainer keeps the code that handles several tool calls per turn, since the old and the new model are both listed.